Before a Go file can call `anthropic.NewClient()` and reach the Claude API, the module that defines the `anthropic` package has to be fetched and imported. The fetch happens in a terminal:

```bash
go get github.com/anthropics/anthropic-sdk-go/v2
```

That module is the Anthropic Go SDK, which needs Go 1.25+. The matching line in the Go file is `import "github.com/anthropics/anthropic-sdk-go/v2"`, with `/v2` kept at the end exactly as in the command, and the imported identifiers then carry the prefix `anthropic.`.